**Helping Claude locate a metric in a Skill's reference files**

When an Agent Skill stores finance, sales and product details in separate files under `reference/`, its author can supply ready-made searches for particular metrics. Each command pairs a search term with the domain file that covers it:

```bash
grep -i "revenue" reference/finance.md
grep -i "pipeline" reference/sales.md
```

A third search in the same style looks for "api usage" in `reference/product.md`. These grep commands go in `SKILL.md`, the Skill's overview and navigation file, where the BigQuery example gathers them under the heading "Quick search."